An architecture studio keeps each building's work in its own claude.ai project, and the office manager wants Claude costs split the same way. The developer's first attempt comes back with a `400` status.

The relevant tool is the Usage and Cost Analytics API, currently in beta, which can break down cost and tokens by claude.ai project and project tag. Access is conditional. Grouping or filtering by `claude_project_id` or by project tags returns `400` unless the caller is a Claude Enterprise organization with access to project tags. A Claude Console organization gets the error, and so does an Enterprise organization that lacks that access.

Keys belonging to a parent organization follow separate rules. Including chat and session tags in a request brings the same project-tag rules into play. An eligible Enterprise organization calls the API with a `read:analytics` key and sends `group_by[]=claude_project_id`.